An in-house lawyer runs ad reviews daily and is never asked which file the work belongs to, while her friend, who keeps work separated by matter, gets that question. Both use the marketing-claims-review skill from the `product-legal` plugin in Anthropic's claude-for-legal repository. The difference lies in a setting. The skill checks `## Matter workspaces` in the practice-level CLAUDE.md configuration file.

If `Enabled` is `✗`, which is the default for in-house users, the skill uses practice-level context and the matter machinery stays invisible. If workspaces are enabled and no matter is active, Claude is told to ask: "Which matter is this for? Run `/product-legal:matter-workspace switch <slug>` or say `practice-level`." The friend answers either by running that command with the matter's slug or by saying `practice-level`.